**How many tokens does giving Claude a shell cost me?**

On the Claude API, the bash tool's definition adds a fixed number of input tokens to the request. It is 325 tokens on Claude 4.7 and later models and Claude Mythos Preview, and 244 tokens on Claude 4.6 and earlier models.

That amount comes on top of the tool use system prompt, a per-model prompt that applies whenever any tool is present. On Claude Opus 4.8 with `tool_choice` set to `auto`, the system prompt is 290 tokens, so the two together total 615.

Running commands consumes more. Command outputs on stdout and stderr, error messages and large file contents all use additional tokens beyond the definition.